**`ReportFindings` output in the TypeScript Agent SDK**

`ReportFindings` is a tool in the TypeScript Agent SDK (`@anthropic-ai/claude-agent-sdk`), and its result has the type `ReportFindingsOutput`. The object has three top-level members. `count` is the number of findings reported. `level` is optional and repeats the value Claude passed: `"low"`, `"medium"`, `"high"`, `"xhigh"` or `"max"`. `findings` is the array of findings, echoed back for the result body. The tool requires Claude Code v2.1.196 or later.

```typescript
type ReportFindingsOutput = {
  count: number;
  level?: "low" | "medium" | "high" | "xhigh" | "max";
  findings: Array<{
    file: string;
    summary: string;
    failure_scenario: string;
    // optional per-finding fields omitted
  }>;
};
```